A game developer named Tomás has a Node.js script, `check-command.js`, that inspects shell commands. He wants Claude Code to run it ahead of every Bash command in his project and to refuse the command whenever the script itself breaks.

This calls for a `PreToolUse` hook, a handler that Claude Code runs before a tool call. He puts it in `.claude/settings.json`:

```json
{
  "hooks": {
    "PreToolUse": [
      {
        "matcher": "Bash",
        "hooks": [
          {
            "type": "command",
            "command": "node",
            "args": ["${CLAUDE_PROJECT_DIR}/.claude/hooks/check-command.js"],
            "onFailure": "block"
          }
        ]
      }
    ]
  }
}
```

The `matcher` limits the hook to the Bash tool, while `command` and `args` start the script with node. On most events a failed hook lets the action proceed, so `"onFailure": "block"` is what stops the command when the script fails. That setting needs Claude Code v2.1.295 or later.